**Q: I wrote "@claude review" and put "stop" on the next line, hoping to turn reviews off. Claude started a review instead! How picky is the format?**

For Code Review on GitHub pull requests, the whole comment command has to be on one line at the start of the comment. If `always` or `stop` is misspelled or lands on a later line, Claude reads the comment as a plain `@claude review` and starts a single review, which is what happened to you. Other text can follow the command, and capitalization doesn't matter. This form works:

```text
@claude review stop
Only small cleanups are left on this branch.
```

It ends the pull request's subscription to push-triggered reviews without starting a review.